`design.canva.ai` is the host of the CDN thumbnail URLs that Canva's autofill response returns. According to the gotchas file of the canva-creator skill in Anthropic's small-business plugin, these URLs are short-lived and authenticated, and they expire within minutes. An embed like this one is therefore a broken "Show Image" placeholder by the time the message is shown:

```
![Hero 1](https://design.canva.ai/xxx)
```

The skill tells Claude never to re-embed `design.canva.ai` URLs.